**Matching the SDK's conditional compilation to clear C3668**

To keep an override from failing in a build where `WIN32` is undefined, a Zoom Windows SDK app should put the declaration inside the same `#if defined(WIN32)` ... `#endif` block that the SDK uses. That step is the fix for error C3668, "method with override specifier 'override' did not override any base class methods", given in the build-errors guide of the Zoom plugin in Anthropic's knowledge-work-plugins repository. Its example of a declaration needing the guard is `onNotificationServiceStatus`:

```cpp
#if defined(WIN32)
void onNotificationServiceStatus(...) override;
#endif
```